**Q: I want to try a different system prompt for one run in Claude Managed Agents. Do I have to edit the shared agent or clone it?**

Neither is necessary. Claude Managed Agents (beta) lets you override parts of an agent's configuration for a single session, and the agent itself stays unchanged. An agent is the reusable, versioned configuration that sessions reference by ID. Five of its fields can be overridden per session: `model`, `system`, `tools`, `mcp_servers` and `skills`. For your experiment, override `system` on that one session, and the stored agent keeps its original system prompt. The same approach works for trying another model, a different tool list, other MCP servers or another set of skills in one session.